**My agent on the Claude API leans heavily on whatever its last few tool calls returned. If automatic clearing kicks in, does it wipe those too? That would be pretty bad for me.**

Recent results survive. In tool result clearing (`clear_tool_uses_20250919`), a strategy of the beta context editing feature enabled by `context-management-2025-06-27`, the API removes the oldest tool interactions first and preserves the newest.

How many survive is controlled by `keep`, which counts tool use/result pairs, meaning a tool call together with its result. The default is 3 tool uses. If your agent needs a longer working history, raise it, as in this Python value that retains five pairs:

```python
context_management = {
    "edits": [
        {
            "type": "clear_tool_uses_20250919",
            "keep": {"type": "tool_uses", "value": 5},
        }
    ]
}
```